**Message, JID and credential practices in build-zoom-team-chat-app**

The build-zoom-team-chat-app skill, part of the partner-built Zoom plugin in Anthropic's knowledge-work-plugins repository, includes three security practices on data handling for Zoom Team Chat integrations. Messages are to be sanitized by limiting them to 4096 characters and removing control characters. JIDs, the identifiers carried in fields such as `to_jid`, are to be validated against the format `user@domain` or `channel@domain`. Credentials belong in environment variables and are never to be hardcoded.